**Push-based and pull-based Claude ticket routing, side by side**

Ticket routing with Claude means classifying a customer support ticket by its intent and sending it to the right destination. Integrating the routing script properly requires a decision about where it fits in the architecture of the wider ticket routing system. Anthropic describes two ways to do this, compared in the table below. A webhook event is a message that one system sends to another system's endpoint.

| | Push-based | Pull-based |
|---|---|---|
| Who makes contact | The support ticket system, by sending a webhook event | Your code, on a given schedule |
| When routing happens | After the routing service receives the event | At pull time, for the latest tickets |
| Drawback | You must expose a public endpoint | It might make unnecessary calls or be overly slow, depending on pull frequency |
| Service wrapper | Required | Required |

The second row follows from the first. A push-based service waits to be triggered, then classifies the intent and routes the ticket. A pull-based service starts the work itself, so a ticket is routed only when a scheduled pull collects it.

The drawback row shows that neither column is free. Push-based routing asks for a public endpoint, because the ticket system has to reach your service. The pull-based cost depends on a setting: a frequency that is too high might produce unnecessary calls to the ticket system, and one that is too low might make routing overly slow.

The last row is identical in both columns. Whichever integration you pick, the Claude routing script has to be wrapped in a service.